Paying twice for a cache write is a risk when an app's own code resends a refused Claude API request to another model. Fallback credit exists to avoid that charge, and the developer has to redeem it. The step belongs to the hand-written approach, chosen when the retry needs custom logic and built entirely by the developer, which Claude Platform calls your own retry.